**Q: We prototyped on Claude Mythos Preview a while back and I'm picking the project up again. Should I carry on with the preview ID, or has something replaced it?**

Move to Claude Mythos 5.2. Its model ID, `claude-mythos-5-2`, is the successor to `claude-mythos-preview` and the one to use in its place. On the Claude API, Claude Mythos Preview is deprecated, meaning it is due to be retired, and the retirement date is still to be announced. Before switching, confirm your access: Claude Mythos 5.2 is available to verified organizations only. An organization without that verification should use Claude Fable 5.2, `claude-fable-5-2`.